The search-strategy skill in Anthropic's enterprise-search plugin calls itself "The core intelligence behind enterprise search." It takes a single natural language question, transforms it into parallel searches written for each specific source, and produces results that are ranked and deduplicated. Those results are then synthesized into a single coherent answer. The frontmatter, which is the metadata block at the top of the skill's `SKILL.md` file, sets the skill's name and marks it as not user-invocable:

```
name: search-strategy
user-invocable: false
```